**Restoring a cached Claude system prompt after an idle gap**

A user may pause a conversation with Claude for longer than 5 minutes, and with the default cache lifetime the cached system prompt can be evicted during that pause. To have the following request put it back, the multi-turn prompt caching pattern for the Claude Messages API gives the system prompt a breakpoint of its own, alongside the one on the newest message. Both breakpoints are set with `cache_control`, as this Python SDK request shows:

```python
client = anthropic.Anthropic()

response = client.messages.create(
    model="claude-opus-5-6",
    max_tokens=1024,
    system=[
        {
            "type": "text",
            "text": "...long system prompt",
            "cache_control": {"type": "ephemeral"},
        }
    ],
    messages=[
        # ...earlier turns
        {
            "role": "user",
            "content": [
                {
                    "type": "text",
                    "text": "Tell me more about Mars.",
                    "cache_control": {"type": "ephemeral"},
                }
            ],
        },
    ],
)
```